Bundle credentials created with the Claude Tag API (in beta, for Claude Enterprise organizations only) are the wrong choice in three situations. A service that authenticates another way, for example through an OAuth sign-in or a client secret, calls for a connector added to the Bundle in claude.ai. A service that requires no credential calls for allowing its host. GitHub is handled by adding repositories to the Claude Tag Bundle.